**A marine ecology lab on a thin budget**

Dr. Okonjo runs a seven-person marine ecology lab at a university. Her students each pay for their own AI subscriptions, and she would like one shared arrangement that the lab can afford.

The Claude Team plan for scientists fits her case. It gives academic and non-profit research groups and labs discounted access to a Claude Team subscription plan. As principal investigator, she can sign up directly, verify her eligibility, and then invite the whole group.

She should know three conditions before counting on it. The discount goes only to verified research groups, and it is offered to a limited number of them. Her final pricing is confirmed after verification at sign up. Terms also apply, published at anthropic.com/legal/team-plan-for-scientists-terms.